**`{"type": "url", "url": ...}` as an image source**

`url` appears twice in this kind of `source` object for the Claude Messages API: once as the value of `type` and once as the key that holds the image's web address. Anthropic's Python vision example fills it with the address unchanged:

```python
"source": {
    "type": "url",
    "url": "https://platform.claude.com/docs/images/vision-example.jpg",
}
```

The example's `base64` option downloads the same image and encodes it before sending. Its `url` option performs neither step, and its `source` includes no `media_type` or `data` field.